Commands/Workflows is a 20-point criterion in the rubric that the claude-md-improver skill (CLAUDE.md Management plugin) applies to CLAUDE.md files. Full marks require that all essential commands are documented with context: build, test, lint and deploy commands are present, the development workflow is clear, and common operations are documented. A file scores 15 when most commands appear but some context is missing, 10 for basic commands with no workflow, 5 for few commands with many missing, and 0 when no commands are documented.